# On-call runbook: a service's Claude API calls are failing overnight

Use this runbook when an alert shows failed calls to the Claude API. Find the HTTP status and the error type, then follow the matching branch.

## Branch A: let the retries run

Only three error types qualify for automatic retry.

- **529 `overloaded_error`**: the API is temporarily overloaded.
- **500 `api_error`**: there is an issue in Anthropic's service. This is a separate error from the 529, so record which of the two occurred.
- **429 `rate_limit_error`** caused by too many requests.

## Branch B: stop retries and contact the account owner

- **429 `rate_limit_error` caused by a monthly spend cap.** It shares its status and type with the rate-limit case in Branch A, but it is not retryable. Establish which cause applies before treating a 429 as temporary.
- **402 `billing_error`.** A billing or payment problem returns this code, and it is not retryable either.

Spending trouble can therefore appear as a 402 or as a 429. An absence of 402 responses does not rule it out.

## Branch C: stop retries and check the key

A **401 `authentication_error`** is not retryable. Ask whether the service's API key was revoked or deleted, and whether a recent configuration change damaged it, because a key with an invalid format is rejected with the same 401.

## Any other status

Statuses 400, 403, 404 and 413 are also non-retryable. If the service is resending requests that failed with one of them, disable that loop and hand the error message to the team that owns the calling code.